**Is there an API call that tells me how much my whole organization spent on the Claude API each day?**

Yes. The Claude API has a Get Cost Report endpoint, `GET /v1/organizations/cost_report`, which reports your organization's Claude API costs in USD. The figures are aggregated into daily buckets, so each entry in the response covers one day of spending.

Be aware that this endpoint is marked legacy. It belongs to the legacy Usage and Cost API, and new integrations should call `GET /v1/organizations/analytics/cost` in the Usage and Cost Analytics API. A basic request to the legacy endpoint looks like this:

```bash
curl -G https://api.anthropic.com/v1/organizations/cost_report \
    -H 'anthropic-version: 2026-10-21' \
    -H "Authorization: Bearer $ANTHROPIC_API_KEY" \
    -d 'starting_at=2024-10-30T23:58:27.427722Z'
```